# Self-test: four lines from a Claude Enterprise MCP tunnel proxy log

An MCP tunnel install in Claude Enterprise runs a tunnel client and a proxy, and the proxy passes requests to your MCP servers. Answer each question before you read on. For a research preview tunnel in claude.ai, the answers hold only on release 3.0.0 or later.

**1. The log shows `request completed` with status 308. Which proxy setting produced it?**

No proxy setting did. The proxy hands back whatever the MCP server answered, without changes, so the status came from the server. A 301, 302, 307, or 308 is corrected in the connector URL, and a 421 is corrected in the server's settings.

**2. The connector URL ends in `/mcp`, and the server redirects to `/mcp/`. What do you edit?**

Edit the connector URL so that it ends in `/mcp/`. It needs the final path, and a trailing slash counts as part of that path.

**3. You find one `tls handshake failed` line, written during a reconnect. Is the certificate broken?**

That line alone isn't evidence of a fault, because a single one during a reconnect is expected. The message becomes significant when every request produces it. That pattern means Anthropic is rejecting the certificate that the proxy presents.

**4. The proxy logs `IP validation failed`, and a colleague suggests disabling the validation. Do you agree?**

Decline, and leave IP validation on. Find out which address the MCP server's hostname resolves to. If that address is legitimate, allow another address range and apply the change. If it isn't legitimate, don't allow it.